A government entity that has no FISMA Authority to Operate can still have the Managed Devices and Malware Protection, Background Checks, and Incident Procedure requirements satisfied for Specialized Access in Anthropic's Cyber Verification Program. It does so through a national scheme equivalent to a FISMA Authority to Operate with an annual independent Inspector General assessment against NIST SP 800-53. The scheme covers only those three items, and the entity must keep meeting the others. This option comes from the provision titled Government Entities.